Personal keys and service account keys are the replacements for a legacy workspace API key on Claude Platform in the remaining case: code that is not a workload with an identity provider and does not run on your own computer. A personal key acts as you, with your roles, and suits a tool that only you run. A service account key acts as a service account and suits a shared or unattended workload. Either one is tied to an identity, unlike the workspace key, which acts as no one.